Four checks apply to every listing in a content audit: whether attributes are missing, whether the description is too thin to search on, whether the record contradicts the category, and whether an image is absent where that type of product usually has one. Candidates are found by running `search_listings` with an empty query plus the quality filter, and each is then opened with `get_listing`. This procedure is what the merchant agent's catalog-listings skill, from Anthropic's anthropics/commerce-agents repository, prescribes for Claude.